Hoping to make his language-exchange app feel faster, Tomás plans to grab the camera and microphone stream as soon as the client is set up, before the user has entered the session. The Zoom plugin's Video SDK reference, in Anthropic's knowledge-work-plugins repository, rules that out: in the Zoom Video SDK, `client.getMediaStream()` is marked "only after join". It must follow `await client.join(...)`, and `startVideo()` and `startAudio()` are called on the stream it returns.

```js
await client.join(...)
stream = client.getMediaStream()
await stream.startVideo()
await stream.startAudio()
```

The reference describes calling APIs out of order as a very common bug, so Tomás keeps the stream call below the awaited join.